A trusted organization's API keys and access tokens are not counted as coming from "another organization" by the Claude API restrictions on cloud sandboxes with `limited` networking in Claude Managed Agents (beta). That label otherwise covers any Claude organization besides the one running the session, and some calls fail when it applies. One exception exists: the carve-out for trusted organizations does not hold when a call triggers a Claude Code routine.